**Worked example: keeping buttons reachable with safe area insets**

Suppose an MCP App in Claude shows an itinerary with a "Confirm" button pinned to the bottom. On a phone in full screen mode, the app fills the entire screen while Claude's chat input and navigation bar are overlaid on top. The app should use the full viewport width and support portrait and landscape where that makes sense, but critical UI has to stay in the safe area.

The safe area is the region where the mobile navigation bar and chat input don't cover the app and where the chat screen's content margins are respected. Anything rendered outside it can't be interacted with. A button sitting under the navigation bar is simply unusable.

The host supplies the needed measurements as pixel values in `hostContext.safeAreaInsets.{top, right, bottom, left}`. Apply them as padding on the root container:

```js
const { top, right, bottom, left } = hostContext.safeAreaInsets;
root.style.padding = `${top}px ${right}px ${bottom}px ${left}px`;
```

If the itinerary were a scroll-snap list instead, the same values would go into `scroll-padding`, so that each item comes to rest inside the visible region.

The fix matters beyond phones. On web and desktop, Claude's composer can overlay the bottom of an inline app. For that reason the "Confirm" button shouldn't sit flush against the bottom edge, and no interactive control should be placed flush against any edge.